**Self-test: six scenarios on custom tools in Claude Managed Agents self-hosted sandboxes**

Custom tools are tools that your code runs on the agent's behalf. Try each scenario before reading its answer.

**1. A tool served by your worker needs an internal ticketing service that the sandbox was never configured to reach. Will it get through?**
It won't. The worker runs the tool inside the sandbox, which confines it to the internal services, credentials and network egress configured for that sandbox.

**2. You use the sandbox-per-session pattern and want to serve a custom tool. Where does the SDK worker run?**
Run it inside the sandbox.

**3. An MCP server sits inside your network and you would rather not operate a tunnel. What is the option?**
Wrap the server as custom tools, which exposes its tools to the agent through your worker.

**4. Your agent runs on Claude Models on Google Cloud (Anthropic managed). Does the worker use the environment key?**
No. There you write your own worker, it authenticates with Google Cloud credentials, and it delivers each custom tool's result as a `user.custom_tool_result` event.

**5. Besides returning results, what should a worker you wrote yourself do for each custom tool call?**
It should act on the call's permission outcome. The SDK worker does this in certain SDK versions.

**6. What are the release status and the retention terms?**
The feature is beta on the Claude API and Claude Platform on AWS, with the header `managed-agents-2026-04-01`. Zero data retention (ZDR) does not apply, except for self-hosted Managed Agents under Legacy ZDR. Because a session is a stateful resource, its transcript remains until you delete it.